**Q: Where do the instructions go in a Claude skill? What format?**

They go in SKILL.md, directly after the YAML frontmatter, and they are written in Markdown. That is the arrangement given in Anthropic's guide to building skills for Claude. The frontmatter is the block between the `---` lines at the top of the file, holding the skill's `name` and `description`. Everything that tells Claude how to carry out the work follows it:

```markdown
---
name: your-skill
description: [...]
---

# Your Skill Name

## Instructions
```

The file therefore has two parts in two formats: YAML at the top, Markdown for the instructions below.